An engineering director is thinking of setting aside a few weeks for every team to ship something with AI, and he wants to know whether another company has tried it. monday.com did. Its rebuild into an agent-first product unfolded in three phases, and in the first one, as frontier LLM technology matured and customer excitement grew, monday teams embedded AI capabilities into the original platform. That phase culminated in May 2025 with an internal "AI month": four weeks dedicated to shipping AI features or products across the company. According to claude.com's August 2026 account, adoption was strong and generated excitement, but the team soon hit a ceiling, and monday later shifted from adding AI to features toward building it natively into the platform.